`pending_permission_requests`, the array of unresolved permission requests on the wrapper of a successful `initialize` response, is read by the TypeScript Agent SDK on the app's behalf. The SDK dispatches each entry to the app's `canUseTool` callback. This is the same redelivery that `reinitialize()` triggers after a transport gap. An entry can repeat a request that the callback already received before the connection dropped, so the callback should treat repeated request IDs idempotently.